Kwame, a paralegal, followed the email from IT: he opened Claude Desktop, signed in with his work address, and restarted when prompted. The app seems ready to use, and he wants to confirm that it picked up his firm's setup before he starts drafting.

His firm deploys Claude Desktop 3P with the Enterprise Admin Console, so the app should download the firm's settings and send model requests to the firm's inference provider. Two places in Claude Desktop confirm that this worked. The account menu at the bottom of the sidebar shows the organization's name, and **Settings > Privacy** names the inference provider. If either is missing, setup needs troubleshooting. When standard Claude Desktop appears after a click on **Restart**, an administrator checks that the **Connection** page was saved, and Kwame then quits and reopens the app and restarts when prompted.